**If I enable tracing in both the Anthropic SDK and the Claude API, do I end up with two disconnected traces per request?**

*I'd rather not stitch records together by hand.*

You get one trace. Claude Platform has two kinds of OpenTelemetry tracing, SDK tracing and API tracing, and each can run alone or alongside the other. With both set up, the spans (individual steps) from the SDK and the spans from the API for a given request appear together in a single trace. The combination also captures everything either kind records: for example, server tools, which only API tracing sees, and client tools run by the tool runner, which only SDK tracing sees. Claude Code can handle the setup with this prompt:

```text
Set up OpenTelemetry tracing with the Claude API and Anthropic SDK
```